**Working out how much input a cached Claude request really sent**

Finding the true input size of a Claude API request that uses prompt caching takes a sum of three numbers from the usage response. The first is the tokens retrieved from cache, `cache_read_input_tokens`. The second is the new tokens being written to cache, `cache_creation_input_tokens`. The third covers uncached tokens that follow the last cache breakpoint, and it carries the name `input_tokens`. Treating that third field as the total typically undercounts by a wide margin and gives a wrong picture of costs and rate limit usage.